Apart from contacts, campaigns and templates, a Brevo account connected to Claude has two tools whose names point at the account itself and at its senders. The first is `accounts_get_account` and the second is `senders_get_senders`; both have get in their names. These account-level tools are part of Brevo, the Claude marketplace plugin with the tagline "Analyze campaigns, know your audience and create drafts".